# Code review: a Go client for Claude in Amazon Bedrock

The pull request adds a Go call to the Messages API on Amazon Bedrock's `bedrock-mantle` endpoint. A matching C# service is planned.

```go
client, err := bedrock.NewMantleClient(
	context.Background(),
	bedrock.MantleClientConfig{AWSRegion: "us-east-1"},
)
if err != nil {
	panic(err)
}

message, err := client.Messages.New(context.Background(), anthropic.MessageNewParams{
	Model:     "anthropic.claude-opus-5-5",
	MaxTokens: 1024,
	Messages: []anthropic.MessageParam{
		anthropic.NewUserMessage(anthropic.NewTextBlock("Hello, Claude")),
	},
})
if err != nil {
	panic(err)
}
```

**Comment 1, dependency.** Bedrock support lives in its own module path. Please add the install command to the setup notes: `go get github.com/anthropics/anthropic-sdk-go/v2/bedrock`.

**Comment 2, constructor.** This part is correct. `bedrock.NewMantleClient` takes a context and a `bedrock.MantleClientConfig`, and it returns both a client and an error. The code checks that error before calling `client.Messages.New`.

**Comment 3, region.** Setting `AWSRegion` in code is one of two supported routes. To configure the region per deployment, drop the field and set `AWS_REGION`. If both are absent, the Go SDK tries `AWS_DEFAULT_REGION`, as every SDK except Java does.

**Comment 4, the C# counterpart.** Install with `dotnet add package Anthropic.Bedrock`. The equivalent client and call look like this:

```csharp
using Anthropic.Bedrock;
using Anthropic.Models.Messages;

var client = new AnthropicBedrockMantleClient(new() { AwsRegion = "us-east-1" });

var message = await client.Messages.Create(new()
{
    Model = "anthropic.claude-opus-5-5",
    MaxTokens = 1024,
    Messages = [new UserMessageParam { Content = "Hello, Claude" }],
});
```

Watch the spelling differences when porting. Go uses `AWSRegion` and `Messages.New`, while C# uses `AwsRegion` and `Messages.Create`. The region rules from comment 3 hold for C# unchanged.